Analysts at Farid's research firm complain that one-off questions, such as a quick unit conversion, crowd their sidebar and search results. They ask for a throwaway kind of conversation that leaves the list clean.

Incognito chats in Claude Desktop on third-party platforms (3P) fit. An incognito chat stays out of the user's history and search, and Claude doesn't use memory in it. The feature needs Claude Desktop 20.10192.0 or later and is off by default.

Farid, the administrator, updates the devices first, because an earlier version doesn't recognize the key. He then sets `incognitoChatsEnabled` to `true`, and users can start these chats with **Use incognito** on the home screen.

One warning applies before he flips the key. The app deletes incognito chats, and deleted ones can't be recovered, so an organization that must keep users' conversations leaves `incognitoChatsEnabled` unset.